Suppose a channel member updates Claude Tag's instructions for a Slack channel from the Configure page on claude.ai, and an admin later opens that channel's page in Claude Tag admin settings. The admin sees the member's text. The reverse holds as well: whatever the admin writes shows up on the Configure page. This works because the two surfaces write to the same instructions, labeled **Channel instructions** in each.